Data Access audit logs in Google Cloud are what an admin turns on to find a Claude Tag agent's subject, the identifier in its identity token, for a federated Google Cloud identity. Google keeps these Cloud Audit Logs entries off by default. The admin enables them for two APIs, the Security Token Service API and the API that Claude calls, then has Claude send the request again and looks for the subject in the sign-in entry.